**Q: I'm new to MCP. I set up the Managed Agents TypeScript server from claude-quickstarts in Claude Desktop, but no `managed-agents` tools appear. Where do I start?**

The quickstart (`managed-agents/mcp-server-typescript` in anthropics/claude-quickstarts) names two causes: the config path is wrong, or `bun`, the runtime that launches the server, is not on PATH for the Desktop process. On macOS the config file is `~/Library/Application Support/Claude/claude_desktop_config.json`. Give `bun` as an absolute path:

```json
{
  "mcpServers": {
    "managed-agents": {
      "command": "/absolute/path/to/bun",
      "args": ["run", "/absolute/path/to/managed-agents/mcp-server-typescript/src/server.ts"],
      "env": {
        "ANTHROPIC_API_KEY": "<your key>",
        "CLAUDE_ENVIRONMENT_ID": "<from step 1>"
      }
    }
  }
}
```

The `<from step 1>` placeholder stands for the ID of the environment you created during setup. Restart Desktop after editing, and check Desktop's MCP logs.